**Q: Fairly new to distributed tracing here. If my app has a span for "handle support ticket" and it talks to Claude partway through, how do those pieces end up linked, and which is the parent?**

Your span is the outermost one. A span is OpenTelemetry's record of one operation, and spans can contain other spans. To connect Claude API spans to your own traces, make the Anthropic SDK call from inside one of your spans. That produces three levels: your ticket-handling span contains the SDK span, and the SDK span contains the API span.

In Python, being inside the span means placing the SDK call, such as `client.messages.create(...)`, within a `with tracer.start_as_current_span(...)` block, where `tracer` comes from OpenTelemetry's `trace.get_tracer(...)`.